The Uber plugin for Claude displays the ride options that are available for a trip. UberX, UberXL, Comfort and Black are the examples given in its Claude marketplace listing. Alongside those options, the plugin presents three kinds of information: pricing, estimated arrival times and product details. The listing says this information appears instantly.